A film-festival scheduling tool is moving between clouds, and its build image carries leftovers from each stage: Workload Identity Federation env vars, Google Cloud settings and AWS settings. The engineer needs to predict which one the Anthropic CLI, `ant`, will use.

The first match wins. After an API key and an auth token, `ant` checks in this order:

1. The profile named by `--profile` or `ANTHROPIC_PROFILE`
2. Workload Identity Federation env vars
3. Claude Models on Google Cloud (Anthropic managed) settings
4. Claude Platform on AWS settings
5. Microsoft Foundry (`ant` 2.6.0 or later)
6. Amazon Bedrock (`ant` 2.15.0 or later)

The active or default profile on disk comes after all of these. In this image, federation wins unless a key, token or named profile is present. Removing the federation variables would hand the choice to Google Cloud, ahead of AWS.